# Worked Example: Giving a stdio Database Server Its Credentials

Suppose a Claude Code plugin launches a database server over stdio using the Model Context Protocol (MCP). The authentication reference in the plugin-dev toolkit's mcp-integration skill says that stdio servers receive credentials through environment variables, and it uses this case as its illustration.

The author first writes the server entry. Beside `command` and `args`, an `env` object maps each variable that the server needs to the user's value:

```json
{
  "database": {
    "command": "python",
    "args": ["-m", "mcp_server_db"],
    "env": {
      "DATABASE_URL": "${DATABASE_URL}",
      "DB_USER": "${DB_USER}",
      "DB_PASSWORD": "${DB_PASSWORD}"
    }
  }
}
```

The user then sets those three variables in their shell:

```bash
export DATABASE_URL="postgresql://localhost/mydb"
export DB_USER="myuser"
export DB_PASSWORD="mypassword"
```

A second route appears in the reference's documentation template. Instead of exporting each value, the user creates a `.env` file and adds it to `.gitignore`:

```
DATABASE_URL=postgresql://localhost:5432/mydb
DB_USER=myuser
DB_PASSWORD=mypassword
```

The template loads that file with `source .env` or with `export $(cat .env | xargs)`.

Finally, the author puts both routes in the plugin's documentation, since the template exists to tell users how to supply the values. If the same plugin also called a token-authenticated server, the reference would ask for more: token requirements should always be in the README, covering the required environment variables, how to obtain the tokens, and which permissions they need.